**Why a cache marker inside `configs` is not accepted**

When several member tools load together as a single definition, the Claude API takes the prompt caching marker for the whole set and refuses it on an individual member's `configs` entry. That describes both the computer use toolset and the browser use toolset. For either one, the developer adds the following `cache_control` field to the toolset entry itself, and the resulting breakpoint falls after the toolset's definition.

```json
"cache_control": { "type": "ephemeral" }
```